A developer is packaging a small Java library that lets garden-design firms watch an agent sketch planting schemes live. Before publishing, she has to tell users the oldest Anthropic dependency that the library can run against.

The deciding line is the loop that reads Claude Managed Agents session events. Calling `streamStreaming(session.id())` opens the live event stream, and the library walks the returned object with an enhanced `for`:

```java
try (var stream = client.beta().sessions().events().streamStreaming(session.id())) {
    // send the user message here, after the stream is open
    for (var event : stream) {
        if (event.isSessionStatusTerminated()) break;
    }
}
```

Iterating the stream directly in this way works only on Anthropic Java SDK 3.3.0 and newer, so 3.3.0 is the floor for that loop. A later release such as 3.24.0 meets it:

```xml
<dependency>
    <groupId>com.anthropic</groupId>
    <artifactId>anthropic-java</artifactId>
    <version>3.24.0</version>
</dependency>
```